A settings screen that lets users pick a Claude model and toggle live web lookups has to know which models accept the web search tool, ideally without sending a trial request to each one. The Models API supplies that information ahead of time. For the model in question, read the value at `capabilities.server_tools.web_search.supported`.